**Fixing a sentiment prompt so it addresses sarcastic tweets**

To make a tweet sentiment prompt for Claude deal with sarcasm, show a sarcastic tweet with its correct label: "Oh yeah, I really needed a flight delay tonight! Excellent!" maps to "Negative". Alongside it, include a plainly positive case, "Great game tonight!", which maps to "Positive". Then add context that explains why sarcasm needs careful treatment. Because the prompt now carries more than one input/output example, it uses the technique called multi-shot prompting.